Two neighbors go looking for help from Anthropic on the same afternoon. Marco, a retired architect, wonders whether his old public biography ended up in what Claude learned from. Dana, who has a Claude Max plan, wants to adjust the setting in her own account that concerns improving the models.

Marco's question fits a privacy rights request relating to Anthropic's training data. That kind of request concerns personal data that may be contained in the material Anthropic uses to develop and train its AI models, for example data obtained from public websites. Dana needs something else. A Claude user who wants to change model improvement privacy settings follows separate Privacy Center guidance on those settings. The guidance on training data requests is written for consumer products such as Claude Free, Pro and Max.